Appliance manuals reach a spare-parts shop as PDF files, and the developer wants each numbered part in a diagram to be clickable. Claude returns positions, but no scale factor the developer tries lines them up with the page.

PDF pages sent to the Claude API are rasterized, meaning converted into pixel images, on the server at sizes the developer doesn't control. Claude's coordinates are pixels in the image it processes, so they can't be reliably mapped back to the PDF page.

The solution is to rasterize each page to an image in the shop's own code and send that image. Its dimensions are then known. A page image within the model's limits is not resized, so the coordinates match it directly. Those limits are 2576 px on the long edge and 4784 visual tokens for Claude 4.7 and later models, and 1568 px and 1568 visual tokens for all others.